**Thinking of adding a pre-flight check: if `enforcement_status` is `unrestricted`, skip refusal handling for that customer. Safe?**

Keep the refusal handling. On a Claude Platform user profile, `unrestricted` tells you one thing: the profile shows no open enforcement action, meaning no restriction or ban. It is not a promise that requests will be served. Anthropic can refuse a request carrying that profile's ID for a reason the enforcement fields don't reveal. On Claude Platform on AWS, the fields also don't always report actions.

Have your error path log two values for each refused request: its request ID and the user profile's `uprof_` ID. Include both if you ask Anthropic about the refusal.